**`./scripts/lint` and `./scripts/format` in anthropic-sdk-ruby**

`./scripts/lint` runs the linters and type checkers of the Anthropic SDK for Ruby (repository anthropics/anthropic-sdk-ruby) from a separate bundle, defined by `lint/Gemfile` and `lint/Gemfile.lock`. If that bundle's gems are missing, the script installs them. It works on the version in the `.ruby-version` file, which is the oldest Ruby the library supports. Its companion `./scripts/format` uses the same bundle to format and fix all lint issues automatically.

```bash
$ ./scripts/lint
$ ./scripts/format
```